**`prefix_mismatch_behavior` when removing the advisor tool**

Setting `prefix_mismatch_behavior` to `"drop_block"` avoids an error that can occur with the advisor tool (`advisor_20260301`, beta on the Claude Messages API). The situation arises when you remove the tool from `tools` partway through a conversation, for example after reaching a client-side cap on calls to the advisor model. If you also send earlier thinking blocks back, that removal can return a 400 error, which the setting prevents.